**Sorting a radio station's to-do list**

A community radio station's only developer has three tickets open. The playlist builder is a loop she wrote around `client.messages.create()`. The show-archive tagger was built with the Claude Agent SDK. A third ticket asks for a newer model. She wonders which of these have a known route to hosted agents.

Claude Managed Agents, in beta under the header `managed-agents-2026-04-01`, has a migration path for both starting points. For the playlist builder, a custom Messages API loop, managed infrastructure replaces most of the loop code. For the tagger, the Agent SDK runs in a process she operates while Managed Agents runs in Anthropic's infrastructure, so most of the work is mapping SDK configuration objects to API-side equivalents. An existing agent can be moved to a new model as well.

If the station uses Amazon Bedrock, parts of this guidance do not apply as written, and the Bedrock-specific Managed Agents guidance comes first.